**Q: Our gateway, set through `ANTHROPIC_BASE_URL`, rejects pre-release betas, so we can't drop `CLAUDE_CODE_DISABLE_EXPERIMENTAL_BETAS=1`. I assume that means giving up auto mode's server-side checks in Claude Code?**

It doesn't. Leave that variable in place and turn the checks on explicitly by adding `CLAUDE_CODE_AUTO_MODE_SERVER=1` in the shell or in user settings:

```
export CLAUDE_CODE_DISABLE_EXPERIMENTAL_BETAS=1
export CLAUDE_CODE_AUTO_MODE_SERVER=1
```

Pay attention to where the betas variable comes from. When your organization's managed settings are what set `CLAUDE_CODE_DISABLE_EXPERIMENTAL_BETAS`, `CLAUDE_CODE_AUTO_MODE_SERVER=1` has to go into managed settings as well. Then restart Claude Code and confirm the result in the **Auto mode server** row of `/status`.